**Denying an action without ending the turn**

If you want Claude to keep working after you refuse an action in Claude Code, give a reason: answer **No** on the permission prompt with a comment attached, and Claude receives the text as the grounds for the denial. The turn stops when a main-conversation prompt is answered with an uncommented **No**. A note meant to be read after the action's result goes with **Yes**, since Claude Code executes the action and then forwards the comment.